Before approving a pull request that disconnects the company's Amazon S3 bucket from a construction-estimate assistant, a reviewer leaves a comment: where will Claude's safety data go afterward, and starting when?

The change sets the workspace's `inference_data_privacy.safeguards_storage` to type `internal` through the Claude Platform Admin API. That value removes the workspace from Enterprise Frontier Safeguards (EFS), the beta feature under which the workspace was sending its Sealed Safety Data to a customer-owned bucket.

On timing, a detach behaves like an attach: it doesn't take effect right away, so the team keeps the bucket and Anthropic's access to it. On destination, new Sealed Safety Data goes to Anthropic-managed storage once the change has taken effect. The exception is a workspace that returns to Legacy Zero Data Retention (ZDR), whose new data doesn't follow that path.